email-list-growth-audit is a skill in the Email List Growth - Automations.app plugin on the Claude marketplace. It audits a website URL or a signup funnel and then prioritizes email list growth across popups, forms, landing pages, social and offline channels. Its description recommends it for two situations: building a growth plan, or dealing with low signup rates.